The getting-started component is part of Microsoft Ads by Markifact, a plugin in the Claude marketplace. It teaches how to use the Markifact plugin to discover and run marketing operations, how to select connections and accounts, and how to work with files. Markifact's description says to use it for onboarding or for guidance on the plugin's workflow.